**Working through a large repository one area at a time**

When a repository is large, scan it for vulnerabilities in pieces. Run one scan on, say, your authentication code, and another on your API layer whenever you like. The Claude Security plugin in Claude Code supports this by offering focused scopes to choose from, and each run adjusts its size to match the scope you select. To learn what a given run looked at and what it left out, read the coverage section in that run's report.